The agent prompts inside a dynamic workflow deserve a close read in Claude Managed Agents (beta), because the workflow itself writes the prompts that its agents receive. During a review, find verdict words such as "passed" or "confirmed" and see how each prompt defines them. For example, check whether a prompt says what evidence a finding needs before the agent may call it "confirmed", and whether that definition matches what the developer means by the word.